Players of a chess-coaching app can tap a "deep analysis" button right after typing a question. The developer needs the extra care from Claude Opus 5.6 on that very question rather than the one after it.

With per-message effort (a Claude API beta, header `mid-conversation-output-config-2026-07-01`), an empty system message carries the new level, and its position decides the starting turn. Set directly after a `user` turn with new input, it applies to Claude's reply to that turn:

```json
{"role": "user", "content": "Why did I lose this endgame?"},
{"role": "system", "content": [], "output_config": {"effort": "high"}}
```

In any other position, such as following an `assistant` turn, the level waits for the next `user` turn with new input. A turn made up solely of `tool_result` blocks does not qualify as one.